The `schedule` object in a Create Deployment request (`POST /v1/deployments`, Managed Agents beta of the Claude API) sets a recurring schedule. It has three parts: `"type": "cron"`, a cron `expression`, and a `timezone` given as an IANA identifier. Anthropic's example, a report compiled every weekday morning, looks like this:

```json
"schedule": {
  "expression": "0 9 * * 1-5",
  "timezone": "America/Los_Angeles",
  "type": "cron"
}
```